The computer toolset in the Anthropic Python SDK (`computer_toolset_20260801`, beta) gives a model desktop tools such as `screenshot`, `left_click` and `type`. What appears on the screen steers the model, so a page, a document or a message can try to make it type into the wrong window or trigger consequential actions. Before running a driver against anything other than a throwaway machine, take three steps: isolate the desktop, gate consequential actions with the `confirm` approval callback, and treat the screen as untrusted.